Hana is wiring up an agent for a film festival and wants both a submissions folder and a schedule file placed under `/mnt/workspace`, the default directory where the built-in tools start. In the beta Create Session request for Claude Managed Agents on Amazon Bedrock, only the file can go there. An `s3_mount` resource (a mounted S3 folder) cannot use `/mnt/workspace` or anything under it. An `s3_object` resource (a copied file) gives the full file path including its name, and may sit under `/mnt/workspace`, though not be `/mnt/workspace` itself.

For both types, `mount_path` lies under `/mnt/` and uses letters, digits, `.`, `_`, `-` and `/`. It has no empty, "." or ".." segment and no trailing `/`, and it allows up to 1024 characters, with 255 per segment (the text between slashes or after the last one). Hana picks `/mnt/submissions` for the folder and `/mnt/workspace/schedule.csv` for the file.